**One helper for both resuming and replying?**

*I'd like a single Python function that builds the assistant message for the next Agent Skills request, whether the run paused or the user just asked something new. Are those two cases the same?*

They differ in what goes into the assistant message. When a Claude Messages API response stops with `pause_turn` (a paused long-running Skill operation), its content goes back whole and unmodified:

```python
messages.append({"role": "assistant", "content": response.content})
```

For an ordinary follow-up, the assistant turn can carry just the text blocks, since the container holds the execution state:

```python
{
    "role": "assistant",
    "content": "\n".join(
        block.text for block in response1.content if block.type == "text"
    ),
}
```

The shared part is the container. In both cases the next request sets `"id"` inside `container` to the earlier response's container ID, alongside the `skills` list.